# How to use the everyday commands added in Claude Code 2.1.59 to 2.1.68

These steps describe features of Anthropic's Claude Code as they were introduced in versions 2.1.59, 2.1.63 and 2.1.68.

**Copy part of an answer.** Run `/copy`, added in 2.1.59. When code blocks are present, an interactive picker lets you select an individual code block or the full response. If you always want everything, choose "Always copy full response", an option added in 2.1.63. Future `/copy` commands then skip the code block picker and copy the full response directly.

**Manage saved context.** Version 2.1.59 introduced auto-memory, where Claude automatically saves useful context. Run `/memory` to manage it.

**Adjust effort on Opus 4.6.** In 2.1.68, Opus 4.6 started defaulting to medium effort for Max and Team subscribers, a level that the changelog describes as "the sweet spot between speed and thoroughness." Change it anytime with `/model`. For high effort on the next turn, use the "ultrathink" keyword, which that release brought back.

**Approve compound bash commands.** Version 2.1.59 improved the "always allow" prefix suggestions for chained commands such as this one:

```bash
cd /tmp && git fetch && git push
```

The suggestions are computed per subcommand instead of treating the whole line as one command.

**Finish a stuck MCP sign-in.** If the automatic localhost redirect doesn't work during MCP OAuth authentication, paste the callback URL to complete authentication. This manual fallback arrived in 2.1.63.

**Find the new bundled commands.** Version 2.1.63 added `/simplify` and `/batch` as bundled slash commands.